`onRawDataStatusChanged` is the callback in the Zoom Video SDK's raw data pipe delegate (`IZoomVideoSDKRawDataPipeDelegate`) that reports a `RawDataStatus`. The Zoom plugin's `RawVideoCapture` example for Windows tests for a single value. It treats `RawData_On` as raw data having started and treats every other status as raw data having stopped, printing a message in either case:

```cpp
void RawVideoCapture::onRawDataStatusChanged(RawDataStatus status) {
    if (status == RawData_On) {
        std::cout << "Raw data started" << std::endl;
    } else {
        std::cout << "Raw data stopped" << std::endl;
    }
}
```